# Administrator questions: Microsoft 365 connector in Claude for Government

**Which permission lets Claude set an automatic reply?**
`MailboxSettings.ReadWrite`, selected under **Access** on the Config page's **Microsoft 365** card. It also creates and deletes mail rules and manages categories. Work on messages uses `Mail.ReadWrite`: creating, editing and deleting drafts; trashing, restoring and deleting messages; marking read or unread; applying and removing categories. Creating, updating, deleting and responding to events uses `Calendars.ReadWrite`.

**With no write permission selected, can files from Claude still reach OneDrive?**
Yes. Those permissions cover only the connector. Claude in Cowork and Code can save to a folder on the member's computer, and OneDrive receives the files if it syncs that folder. **Allowed workspace folders** restricts the folders members can pick.

**Can one group read less than the others?**
It takes a second Entra application with only that group's permissions approved. Enter its **Client ID** on the group's card, select just those permissions under **Access**, and save. Members restart Claude Desktop and select **Connect** again. Look them up to verify which card they get, particularly people in several groups, because a higher-priority group's settings would win.

**How is a member's sign-in ended?**
Revoke their sessions in the Entra admin center. For brokered sign-in (the path that uses the operating system's account picker), removing the account in Windows Settings (**Accounts > Access work or school**) or macOS Company Portal is the other option.

**How fast is session revocation?**
Minutes, on Claude Desktop 1.49585.0 or later where Microsoft's Continuous Access Evaluation applies. Otherwise it takes effect when the current access token expires.